**Can I declare our cloud provider's public IP range in `gatewayInternalNetworks`?**

*Our Claude apps gateway and our dev VMs all live in that range, so the same-block check would prove a machine is ours, right?*

It wouldn't, so don't declare that range. The `gatewayInternalNetworks` managed setting (Claude Code v2.1.268 or later) lets `/login` accept a gateway inside a listed public IPv4 block when the developer's machine connects from the same block. A declared block narrows who can sign in, but it doesn't prove where a machine is. A block shared with other tenants, such as a cloud provider's public range, lets anyone in it pass the same check. Declare only address space that your organization controls, and keep the gateway unreachable from outside your network.